An IT administrator at a logistics firm is asked by his director which of Claude's tools for making decks, documents and dashboards will appear for staff automatically, and which need his approval first.

Anthropic sets the defaults for Claude Artifacts tool by tool. Claude Design, Claude Slides and Claude Docs turn on by default on October 15, 2026. HIPAA-enabled organizations are the exception, and the three tools do not switch on by default there. Claude Dashboards and Claude Motion behave differently: both stay off until an admin enables them.

To change any of this, the administrator opens Organization settings > Artifacts, where admins can manage each tool separately. His report to the director is that three tools arrive on that date unless the organization is HIPAA-enabled, while Dashboards and Motion wait for an admin's decision.